**Am I right that Anthropic's Zingage webinar shows the product actually running, and isn't just a founder telling his story?**

Yes. The on-demand webinar "From 0 to 1: How Zingage Built AI-Powered Home Care on Claude" includes live workflow demonstrations in which Claude automates scheduling, intake, billing, compliance, and crisis management in real time for Zingage, an AI-powered platform serving 400+ home care agencies. Alongside the demos, Anthropic lists a topic called "Scaling agentic AI in HCLS," which offers practical lessons for founders and operators who are building on Claude in healthcare. That part comes with Q&A from both Zingage and Anthropic's Applied AI team.